**Task budgets and resent history**

A task budget (`task_budget` in `output_config`, Claude API beta, header `task-budgets-2026-03-13`) is an advisory token allowance for one agentic turn, and it decrements only by what is new. In an agentic loop, the client resends the full conversation on every request, so the payload keeps growing. The budget is charged for the tokens the model generates and for content it has not seen before. On a supported model such as `claude-opus-5-6`, a message from an earlier request in the same turn is counted once, however many times it is resent.